Before her team relies on Claude to label support tickets, quality engineer Oksana has to find out how well the labeling performs. A colleague worked through Anthropic's "Classification with Claude" tutorial and liked it, but Oksana wants to know which testing tool the tutorial's checks rely on and where the steps are written down.

The guide lives in `capabilities/classification/` in the claude-cookbooks GitHub repository, and it comes with its own evaluation scripts. Those scripts use Promptfoo and sit in the `evaluation/` subfolder, separate from the tutorial notebook, `guide.ipynb`.

The folder's top-level README does not spell out the evaluation steps. It points readers to another file, `evaluation/README.md`. From the root of the repository, Oksana opens:

```
capabilities/classification/evaluation/README.md
```

There she finds the instructions for evaluating with the Promptfoo scripts.